Mapping out logic flows and error handling by hand is what traditional automation platforms demand of users, forcing them to think like programmers, according to Anthropic's case study on the CodeWords automation platform. Visual tools had not removed the difficulty either, in the view of one founder: automation "still requires a technical mindset and has a high barrier to entry even with visual no-code builders." That remark came from Aymeric Zhuo, co-founder of Agemo, which builds CodeWords.